**Worked example: running a paid workshop with the Paperform plugin for Claude**

The Claude marketplace lists a Paperform plugin at claude.com/marketplace/plugins/paperform. Its listing says that users can create forms, take payments and bookings, get documents signed, automate what happens next and analyse the responses. Consider an organiser who is planning a paid pottery workshop and wants to use three of the plugin's skills in sequence.

**Step 1: collect registrations and payment.** The organiser asks for a "registration form with payment". That request fits event-registration-with-payment, the skill that builds an event or workshop registration form. The form collects attendee details and takes payment, and the skill publishes it after confirmation.

**Step 2: automate the follow-up.** Next, the organiser wants something to happen each time a person registers. The build-a-workflow skill builds a workflow in Stepper that acts on a trigger. A new form submission is the trigger that suits this case; the others available are a schedule, a webhook and an app event. The skill tests the steps of the workflow, then publishes it after confirmation.

**Step 3: review what came in.** After registrations have arrived, the organiser says "summarise responses". The summarise-responses skill locates the form's submissions and can filter them, for example by date, so the organiser could look at one week's registrations alone. It then summarises what respondents said, with counts taken only from the data.

Each step lines up with part of the listing's description: step 1 with creating forms and taking payments, step 2 with automating what happens next, and step 3 with analysing the responses.